A person who holds a provisioned seat in a Claude Enterprise plan or Console organization can still be locked out after signing in through Google Workspace. This happens when SCIM auto-provisioning gave Claude one address and the SAML single sign-on login presents another, which is especially likely for people with email aliases. Claude pairs logins with seats by email and accepts only identical strings, so two different addresses belonging to the same person do not match. The condition is called a Google Workspace SSO/SCIM email mismatch.